# Spreadsheet Audit: The Cache Read Column That Overstated Three Models

A cost model compared Claude Fable 5 with current Claude models for a workload that reads 200 million tokens a month from the prompt cache. Every row computed the cache read price as 10% of the base input price.

**Finding.** The 10% rate is the usual one and is correct for Claude Fable 5, where $10 input gives $1 per million cached tokens read. It does not hold everywhere. Claude Opus 5.6, Opus 5.5, Sonnet 5.6 and Sonnet 5.5 bill cache reads at 5%. Claude Fable 5.2, Mythos 5.2, Fable 5.1 and Mythos 5.1 bill them at 2.5%.

| Model | Input / output per MTok | Read rate | Sheet's figure | Corrected |
| :-- | :-- | :-- | :-- | :-- |
| Claude Fable 5 | $10 / $50 | 10% | $200 | $200 |
| Claude Fable 5.2 | $8 / $40 | 2.5% | $160 | $40 |
| Claude Opus 5.6 | $4 / $20 | 5% | $80 | $40 |
| Claude Sonnet 5.6 | $2 / $10 | 5% | $40 | $20 |

**Missing rows.** The sheet omits Claude Fable 5's cache writes: $12.50 per million tokens for the 5-minute cache and $20 for the 1-hour cache. It also ignores the Batch API's 50% discount on input and output. Claude Haiku 5.5, priced from $0.10 / $0.50, should be added as a candidate.

**Comparability.** All five models have a 1M-token context and 128K max output. Knowledge cutoffs differ: January 2026 for Fable 5, June 2026 for Fable 5.2 and Haiku 5.5, and October 2026 for Opus 5.6 and Sonnet 5.6. Fable 5.2 is the current Fable model, and Fable 5 users should consider migrating to it.